At a meal-kit delivery company, comments pour in after every shipment. An engineer wants complaints about late boxes sent to logistics and recipe praise sent to the kitchen team, but his keyword list misroutes anything phrased unusually.

This is a classification job, and structured outputs on the Claude API is built to handle it. The feature makes Claude's response follow a JSON schema sent with the request, so content such as customer feedback can be sorted into categories that application code acts on.

He defines a schema with fields such as `category`, `tags` and `sentiment`, and sends each comment in a user message that asks Claude to classify it. The reply is JSON matching that schema. His routing code reads `category` to choose a team and stores `tags` and `sentiment` for the weekly report. Supported models include `claude-sonnet-5-6` and `claude-opus-5-6`.